**Briefing: Coverage and Drift in the Zoom Plugin's Unreal Reference Map**

*Subject.* The Unreal Reference Map is a short file in the meeting-sdk/unreal skill of the Zoom plugin, which is kept at `partner-built/zoom-plugin` in Anthropic's knowledge-work-plugins repository on GitHub. It condenses Zoom's docs and API reference for the Meeting SDK on Unreal.

*Coverage.* A crawl coverage snapshot in the file gives the number of pages that were captured: `6` from the docs and `1` from the API reference. The API reference count reflects a single consolidated mapping page.

*Division of reference material.* The Unreal SDK wraps the base Meeting SDK, and the map describes how the API reference treats that relationship. Where the wrapper has changed a method or introduced a new one compared with base Meeting SDK behavior, the Unreal reference notes it. Where the base semantics carry over unchanged, the reference points developers to the Windows SDK reference. A developer may therefore need both documents.

*Drift signals.* Under the heading "Drift Signals to Watch", the map names two version-related differences to monitor:

- **Version lag.** The Unreal wrapper's version can fall behind the latest versions of the native platform SDKs.
- **Blueprint changes.** Blueprint is one of the two wrappers that the map names, alongside C++, and the names or signatures of its nodes can differ from one Unreal wrapper release to another.

The map presents both as things to watch for and does not cite specific versions or nodes.